**Briefing: how Netomi chose models for Cortex**

**What Cortex is.** Netomi's ADX Studio (ADX means Agentic Digital Experience) lets a brand's website adapt to each visitor, and Cortex is its Claude-powered interface for digital teams. Teams state business objectives in natural language. Claude then reasons through those objectives against the brand's products, its policies and any priorities that compete. Simulation follows, so a team can see how customers in different circumstances would experience the site before launch.

**Why it exists.** Puneet Mehta, Netomi's Founder and CEO, said that once a digital experience can reason, the way teams manage it has to change. In his words, "They can't design every variation in advance, and they also can't give frontier AI unlimited discretion over a global brand." Netomi built Cortex in response to those two limits.

**The evaluation.** Mehta said the work inside Cortex takes sophisticated reasoning, which is why Netomi chose Claude. The company evaluated five frontier models in Cortex. He reported these outcomes:

- Claude Fable 5.2 came out ahead on the four measures Netomi cares about most: reliability, accuracy, safety and quality.
- Claude Opus 5.5 also performed strongly, and its speed and economics were attractive compared with Netomi's existing models.

**Status.** At the time of his interview for Anthropic's customer story, Mehta described the next step as in progress: Netomi was working toward making Fable the default for Cortex's most demanding reasoning. The results above are Netomi's own account of its evaluation.